A security manager at a logistics firm has three engineers and far more reported code weaknesses than they can handle this quarter. Her question is which of them an intruder would really use, and she wants a tool aimed at that question.

Rubrik Code Guardian is built for it. Its Claude Marketplace listing describes it as an AI code security service, powered by Claude, that security and engineering teams use to find the vulnerabilities attackers would actually exploit. The listing states the aim in one line: "Find the attack paths in your code that matter, and fix them first." An attack path is a chain of separate weaknesses that together form a real route to a company's systems. For this manager, the service offers a way to direct her engineers at those routes before the other items on the list.